A chat assistant on an airline's or a retailer's website reaches only a small share of that site's visitors. For years, assistants of this kind were what one North American software company supplied to large enterprises that wanted AI to help their customers online. That company is Netomi. Anthropic's customer story lists it as medium-sized, in the software industry, and using the Claude Platform.